**Q: Why do the tenant ID and workspace ID both say `default` in workload authorization grants from self-hosted Claude Managed Agents? Did I misconfigure something?**

No, that's expected. In the documented setup for grants, both IDs are always `default`. A workload authorization grant identifies the agent rather than a user, and it carries:

- the agent's ID
- a tenant ID
- a workspace ID
- any scope set on a `wag` vault credential
- any `aud_tenant`, the authorization server tenant, set on that credential

The `aud_tenant` value is distinct from the tenant ID field, and it comes from the vault credential.